Unlimited concurrent turns can be configured on a self-hosted Claude Managed Agents server only with `store.backend: memory`. There, a `0` lifts the default cap of 64 sessions running a turn at once, through `limits.max_active_sessions` (`CMA_LIMITS__MAX_ACTIVE_SESSIONS`). That key is for `memory` alone. With `store.backend: postgres`, the cap is counted in turns per server, 128 by default and never lower than 1, and it's set with `scheduler.max_concurrent_turns` (`CMA_SCHEDULER__MAX_CONCURRENT_TURNS`), which is for `postgres` alone.